**Claude's connector file transfers, compared by plan**

File transfers with connectors let a person ask Claude to send files to supported connected apps (apps linked to Claude through a connector) and to save files from those apps. The changelog entry titled "Transfer files with connectors" announced the feature as generally available, and it described three different arrangements depending on the user's plan.

| Plan | Status of file transfers |
|---|---|
| Pro | On |
| Max | On |
| Ultra | On |
| Free | Chats only, and still rolling out at the time of the announcement |
| Team | Off until an owner turns them on |
| Enterprise | Off until an owner turns them on |

Pro, Max, and Ultra form the simplest group, because file transfers are on for all three.

The Free plan carries two qualifications. One concerns scope: transfers work in chats only. The other concerns timing: the changelog entry said that transfers were still rolling out on Free when it was published.

Team and Enterprise differ from Pro, Max, and Ultra in their starting state. On these two plans the feature begins switched off and stays that way until an owner enables it. General availability therefore does not mean that a member of a Team or Enterprise plan has file transfers already; that depends on whether an owner has turned them on.